**Q: Building a model picker. Which 5-series Opus, Sonnet and Haiku IDs can I mark as accepting a JSON schema?**

Mark seven. Structured outputs, the Claude Platform feature that makes Claude's response follow a JSON schema sent with the request, are supported by these Claude 5-series models:

- Opus: `claude-opus-5-6`, `claude-opus-5-5`, `claude-opus-5`
- Sonnet: `claude-sonnet-5-6`, `claude-sonnet-5-5`, `claude-sonnet-5`
- Haiku: `claude-haiku-5-5`

Opus and Sonnet each contribute three IDs with matching version numbers, while Haiku contributes only `claude-haiku-5-5`. In the Anthropic Python SDK, the chosen ID goes in the `model` argument of `client.messages.parse`, and the Pydantic class for the schema goes in `output_format`.